Intervention details cannot be drafted until the protocol foundation from Step 2 exists. An unfinished Step 2, detected through the `step_2_status` field, or an absent `waypoints/02_protocol_foundation.md` file leads Claude to display an error asking the user to run Step 2 first. A user who chooses to skip the intervention details sees this instead:

```
Intervention details skipped at user request.
Step 3 not completed.
User can return to this phase later if needed.
```

These responses are specified for Step 3 of the clinical-trial-protocol skill in Anthropic's anthropics/healthcare repository.